`setup.sh` is the Agent Battle setup script that the `/cwc-setup` command (anthropics/cwc-workshops) has Claude run with full output captured:

```bash
./setup.sh 2>&1
```

A boxed `OPEN THIS IN YOUR BROWSER` block at the end signals success. A `✗`, printed by a `die()` line, signals failure, and Claude matches the error to the playbook in CLAUDE.md. The script is idempotent, so Claude re-runs it after each fix until `▸ ready` appears. On an error outside the playbook, Claude explains what it sees and asks whether to dig in.